**A Claude Code plugin refuses to install or stays disabled**

If a Claude Code plugin won't install, or installs but remains disabled, one possible cause is a declared dependency that can't be met. Where you look depends on timing. A problem found while installing shows up as that install's error message, whereas a problem found at load time appears under **Errors** in `/plugin`, the panel you open inside a session. Messages of this kind are plugin dependency errors.